The manager of a print shop wants his order follow-up routine turned into something Claude can repeat. He asks what information has to be pinned down for the picture to be complete.

The `build-agent` skill in Anthropic's Small Business plugin answers with a ten-field checklist in its capture guide, `reference/capture.md`:

```
Task:        <what the owner calls it>
Trigger:     <what makes them do it — a date, an email, a request>
Frequency:   <weekly, monthly, ad hoc>
Sources:     <every system, file, or inbox involved>
Sequence:    <steps, in order>
Rules:       <thresholds, exclusions, exceptions>
Judgment:    <where they decide, not the process>
Output:      <what exists at the end, and who sees it>
Never:       <what it must not do on its own>
Time:        <how long it takes by hand — this is the ROI number>
```

Rules and Judgment are separate fields: the first holds thresholds, exclusions and exceptions, while the second marks where the owner decides. The manager is not handed this as a form to fill in. The guide aims for a complete picture without an interrogation and limits Claude to three to five questions before a draft.